Merchants on Shopify can get help through conversation with three kinds of work: setting up when they are new, optimizing their listings, and finding growth opportunities in their business data. Anthropic's enterprise AI transformation guide for retail attributes this conversational commerce guidance to an AI assistant that Shopify runs on Claude, and the assistant's name is Sidekick.